**Switching modes without rewriting the system prompt**

An app with a drafting mode and a review mode might rebuild `system` at each switch. On Claude Opus 5.6 and other models with preserved thinking, that fails the prefix check, which requires the content before returned thinking blocks to be unchanged. Rebuilding it for dates or instruction files has the same effect. The remedy is to freeze `system`, give new values in the newest turn, and append the app's own instructions as a system message: a `role: "system"` entry in `messages`. This remedy doesn't cover text that other people can edit, which needs separate handling.